`document_path_to_markdown` is an example of a custom tool that a developer builds into an MCP (Model Context Protocol) server so that Claude Code can read PDF and Word documents. The tool converts document contents to markdown format. With that server connected, a request like the one below leads Claude Code to use the custom tool automatically, read the document and return the converted content.

```text
Convert the tests/fixtures/mcp_docs.docx file to markdown
```